An engineer at a fitness studio chain is planning the picture-related features of a Zoom class app and asks which pieces are tied to Windows and which are not.

The singleton hierarchy guide in the partner-built Zoom plugin, from Anthropic's knowledge-work-plugins GitHub repository, lists `IMeetingVideoController` as a cross-platform controller under `IMeetingService` in the Zoom Windows Meeting SDK. Its getter is `GetMeetingVideoController()`, and it covers video on/off, spotlight, pin and virtual background.

Below it are three Level 3 helpers, all leaves, meaning the tree of singletons ends there. `IMeetingCameraHelper`, the destination for controlling a remote camera, carries a plain `[LEAF]` tag. The other two, `ISetVideoOrderHelper` and `ICameraController`, are tagged `[LEAF - Windows]`. So although the parent controller is available on all platforms, the engineer must treat those two helpers as Windows-only.